**Questions and Answers: Bito's Work with Claude and Anthropic**

*Why did Bito, a maker of AI developer agents, pick Claude?*
It compared various AI models first. CEO Amar Goel said Claude won on its superior understanding of complex technical queries and its safe handling of sensitive data, and that its ability to understand and generate executable code distinguished it from other LLMs.

*Which capabilities mattered most?*
Anthropic's case study on Bito lists three: reasoning that makes the Bito Wingman coding agent agentic, context management for working through large codebases and interconnected files, and a data protection approach in which customer code is neither stored nor used to train models.

*How did the integration go?*
Goel said, "Integrating Claude in Bito Wingman was seamless due to Anthropic's well-structured API and documentation." He credited the extended context window with letting Wingman and Bito's AI Code Review Agent analyze whole code files and complex pull request diffs, yielding detailed suggestions and architectural insights.

*Can developers use it in their editors?*
Yes. Bito's IDE extensions bring Claude's capabilities into environments like VS Code and JetBrains.

*What return have teams seen?*
According to the case study, teams reported $14 back for each $1 spent on AI developer tooling, and they regained one full work day per sprint that tedious review processes used to consume.

*Where does Bito see this heading?*
Goel pointed to a move from assistive tools to agentic systems that act for developers, saying "Bito Wingman pushes the boundaries of 'coding' in 2025." He called Anthropic's innovation and platform accessibility crucial to Bito's mission to redefine developer productivity.